A tech lead is tired of long Claude Code sessions dying with token limit `400` errors. His company's LLM gateway, the proxy between Claude Code and the model provider, allows less context than the model natively handles, and his team keeps restarting sessions early to stay clear of it. Two environment variables prevent the error. `CLAUDE_CODE_AUTO_COMPACT_WINDOW` should equal the gateway's limit, and its minimum value is 100,000 tokens. `CLAUDE_CODE_MAX_OUTPUT_TOKENS` should sit below the gateway model's output limit. If his gateway capped context at 150,000 tokens and output somewhere above 8,000, the settings could be:

```bash
export CLAUDE_CODE_AUTO_COMPACT_WINDOW=150000
export CLAUDE_CODE_MAX_OUTPUT_TOKENS=8000
```

He substitutes the real figures for his gateway.